**Why the MCP Inspector may report a token as cleared but not revoked**

After clearing OAuth state for a Model Context Protocol server, the MCP Inspector can report that a token was cleared without being revoked. One cause is an issuer mismatch: the token is bound to an issuer other than the one behind the revocation endpoint. Rather than hand the token to a server that did not issue it, the Inspector skips RFC 7009 revocation, removes the token, and says so.